A freelance web developer, Marco, already has a `setup.sh` file that prepares a fresh machine for a client's project. He wants his Claude Code cloud sessions prepared the same way, without retyping it.

He can load it as the setup script of his own cloud environment, the Bash script that runs before Claude Code launches in a new session:

1. Add or edit the environment.
2. Select the **Setup script** row.
3. Type or paste the script into the box that opens, or select **Choose file**.
4. Select **Add environment** or **Save changes**.

**Choose file** accepts a text file up to 64 KB and replaces the box's contents, so anything already typed there is overwritten. Cloud sessions need a Pro, Max, Ultra, or Team plan, or an Enterprise seat that includes Claude Code.